**Patent number prefixes in infringement-triage**

The infringement-triage skill (ip-legal plugin, anthropics/claude-for-legal) tells Claude to check the asserted patent's number first and branch if it has a `D`, `RE` or `PP` prefix. `D` marks a design patent. An `RE` reissue patent is treated as the utility patent it reissued, with reissue-specific defenses flagged: intervening rights under §252, the recapture rule and the original-patent requirement. A `PP` plant patent (35 U.S.C. §161) covers asexually reproduced plant varieties and is routed to plant-patent counsel, because the skill does not analyze plant patents.